After 24 hours, a long-running MCP call that still hasn't ended in a Claude Managed Agents (beta) session with async tools is closed by Anthropic's server, and its result is an error. That error doesn't show that the job stopped: the MCP server receives no cancel request in this case and might finish the work anyway. The 24-hour figure is the maximum time open for a call that becomes an MCP Task.